**Worked Example: A Coding Session with Atlassian Teamwork Graph CLI**

Consider a developer who has just installed the Atlassian Teamwork Graph CLI plugin for Claude Code in a terminal. According to its listing in the Claude marketplace, the plugin connects Claude Code to Jira issues, Confluence pages, Bitbucket pull requests (PRs), Jira Service Management, Trello, Loom, Goals, and 15+ Atlassian products. This walkthrough touches three of them, Jira, Confluence, and Bitbucket, using the five prompts the listing suggests.

Before anything else, she runs `/twg-setup`, the command that connects the plugin and authenticates with her Atlassian account.

Her first request is a check on what is pending: "What are my open Jira issues?" While building a feature, she wants the documentation for it and types, "Find the Confluence page related to this feature". With the code ready, she moves on to Bitbucket: "Create a Bitbucket PR for my current branch". She follows that with a request that spans the pull request and Jira: "Draft a Jira issue from this PR and link it to the epic". On Friday she asks, "Summarize the work I did this week".

Each request is natural language typed into the coding session, which is how the plugin is meant to let users work across the Atlassian ecosystem without switching tools. The session covers four of the tasks the listing names: drafting Jira issues from a PR, linking issues to epics, looking up related Confluence docs, and summarizing the week's work. The listing names one more that she did not try, which is surfacing risks and dependencies.